A mobile developer asks Claude to let her know when the build-fixing session is done. A line about that session appears in her transcript, but Claude doesn't react to it, and on another occasion the line arrives with no status summary.

Both effects come from the inbound control `hold` in Claude Code. Inbound controls govern how a session treats what other sessions send, and they also cover idle notices, the one-time signal that a session on the same machine finished a turn with nothing queued or exited (v2.1.236 or later in both sessions). With `hold` on either side, the notice still arrives but carries less. If the watched session is on `hold`, it omits the one-line status. If the asking session is on `hold`, the notice is shown in her transcript and is not delivered to Claude.